**Matching a return value to its browser action**

Start from the value when writing a driver for the beta SDK browser toolset in Python or TypeScript. A plain string is what `javascript_exec`, `read_network`, `read_console`, `find`, `get_page_text` and `read_page` hand back. One tab entry comes from `switch_tab` or `new_tab`, and a list of them from `list_tabs`, while `close_tab` gives back nothing. A `BetaBrowserNavigateResult` belongs to `navigate`, and a `BetaScreenshotResult` to `zoom` and `screenshot`. The remaining actions have a choice of no value or one line of text.